A marketing operations lead is writing an internal guide for her team and needs the exact tool names that deal with researching brands and keeping track of the team's own brand, products, and creatives. The team uses the AdWhispr Ads plugin for Claude, which provides competitor ad intelligence and campaign execution.

The plugin's tools include these twelve names:

```
find_competitors
compare_brands
get_brand_ads
get_brand_stats
generate_brief
add_brand
get_my_brand
clear_my_brand
add_product
list_my_products
remove_product
list_my_creatives
```

Names such as `find_competitors`, `compare_brands`, `get_brand_ads`, `get_brand_stats`, and `generate_brief` line up with the plugin's research and brief features. The brand names are `add_brand`, `get_my_brand`, and `clear_my_brand`. Products appear in `add_product`, `list_my_products`, and `remove_product`, and creatives in `list_my_creatives`. AdWhispr Ads lists further tools for ad accounts and campaigns.